`app/api/signature/route.ts` is the route that issues Zoom Video SDK signatures in the Next.js App Router example of the Zoom plugin, a partner-built Claude plugin in Anthropic's knowledge-work-plugins repository. It exports an async `POST` function that takes a `NextRequest`, reads `topic` and `role` from the JSON body, signs a JWT, and returns that token as `signature`.

```typescript
import { NextRequest, NextResponse } from 'next/server';

export async function POST(request: NextRequest) {
  const { topic, role } = await request.json();
  // ... build and sign the JWT
  return NextResponse.json({ signature });
}
```